**I assumed the Concentriq LS plugin only lets Claude read annotations on pathology images, not change them. Is that so?**

No, it is not read-only. The Concentriq LS plugin for Claude, listed in the Claude marketplace, provides four annotation tools, and two of them make changes. The tools `create_annotations` and `delete_annotations` add and remove annotations, while `get_annotation` and `list_annotations` retrieve them. Creating annotations is also one of the capabilities that the plugin's listing names in its description, next to searching repositories, folders, and cases, viewing images, and reading AI analysis results. The listing states that the plugin respects the user's existing Concentriq permissions, and that Claude only works with images the user already has access to.